Noor works on one app inside a large shared git repository, with extra worktrees for branches and a submodule for the design library. Her Claude Code desktop background scene appears in some sessions and differs in others.

Anthropic's Theme examples plugin follows three rules here. A session in a linked git worktree takes the theme of its project, and a theme applied or cleared there is the project's. A session started inside a submodule keeps a theme of its own folder, which explains the design library.

The third rule covers a project that is a folder below the top of its repository, as Noor's app is. If the session starts at the top of the worktree, it takes the theme of the repository's top folder. Running `/custom-theme <name>` there saves the theme for that top folder, and not for her app's folder.